# Starter template: the first and last lines of a file-processing job

Most Python jobs that hand data to Claude Managed Agents (beta) open and close with the same calls. This template shows both ends and assumes that `client`, `agent` and `environment` are defined. It does not apply to Amazon Bedrock, where sessions get files without the Files API.

The opening uploads the input and mounts it in the session's sandbox:

```python
file = client.files.upload(file=Path("data.csv"))
session = client.beta.sessions.create(
    agent=agent.id,
    environment_id=environment.id,
    resources=[{"type": "file", "file_id": file.id, "mount_path": "/data.csv"}],
)
```

The closing runs after the agent has written results to `/mnt/session/outputs/`. It lists the files scoped to the session, prints each ID and name, and saves the first listed file locally as `output.txt`:

```python
files = client.beta.files.list(
    scope_id=session.id,
    betas=["managed-agents-2026-04-01"],
)
for file in files:
    print(file.id, file.filename)

content = client.files.download(files.data[0].id)
content.write_to_file("output.txt")
```

Upload and download go through `client.files`, whereas the scoped listing goes through `client.beta.files` with the beta header.

Before reusing the template, confirm that the agent's model supports file mounting. From the 5 generation and previews, the supported IDs are `claude-fable-5-2`, `claude-mythos-5-2`, `claude-fable-5-1`, `claude-mythos-5-1`, `claude-fable-5`, `claude-mythos-5`, `claude-mythos-preview`, `claude-opus-5-6`, `claude-opus-5-5`, `claude-opus-5`, `claude-sonnet-5-6`, `claude-sonnet-5-5`, `claude-sonnet-5` and `claude-haiku-5-5`. From the 4 generation, they are `claude-haiku-4-5-20251001`, `claude-opus-4-8`, `claude-opus-4-7`, `claude-opus-4-6`, `claude-sonnet-4-6` and `claude-opus-4-5-20251101`.